**Web search in Claude Tag channels**

Web search can't be turned off for Claude Tag channel sessions in Slack. The web search capability setting in claude.ai admin settings governs claude.ai chat, not channels. Search runs on Anthropic's servers rather than from the channel sandbox, so Domains entries and egress settings don't govern it. A search opens no new path out of the sandbox, because search requests travel to Anthropic the same way the session's model traffic already does.